**Porting a Claude beta call from Python to another SDK**

Code that calls the Claude API with experimental features switched on goes through a dedicated part of the SDK client, and a port to another language has to respell it. A Python call starts from `client.beta`. Rewritten in Java or Rust, it starts from `client.beta()`. The PHP version begins with `$client->beta`, and a C# or Go version begins with `client.Beta`. All of these are the same thing under different syntax: the beta namespace that the Claude client SDKs expose.